The closing notice for non-lawyers in `/invention-intake`, the invention screening skill in the ip-legal plugin of Anthropic's claude-for-legal GitHub repository, covers the case where no patent counsel is engaged yet. It names one of two starting points. The first is the contact from the practice profile, which the plugin's cold-start interview writes. The second is the professional regulator's IP referral service: the state bar in the US, the SRA/Bar Standards Board in England & Wales, the Law Society in Scotland, Northern Ireland, Ireland, Canada or Australia, or the equivalent in the user's jurisdiction.